The chat filter in a multiplayer game matches messages against a list of banned words. It blocks friendly trash talk between teammates and lets politely worded threats through. The studio tried sending messages to human reviewers, who judged them well, but decisions arrived long after the match had ended.

Claude fits this kind of content moderation because the game needs two things together: an understanding of meaning and a fast decision. Traditional machine learning approaches, such as simple pattern matching or bag-of-words models (which treat text as an unordered collection of words), often have difficulty capturing tone, intent and context. Human moderators excel at semantic meaning but need time to review content. Claude combines semantic understanding with quick moderation decisions.

To prepare, the studio gathers messages that should and should not be flagged, includes the cases its word list gets wrong, and derives its moderation categories from them.